**A warning with no file diff**

Reviewing a pull request for a board-game rules helper, a developer finds "Skill changed outside Terraform" in the plan output. The plan proposes a new version, although none of the files in the repository changed.

The Anthropic Terraform provider shows this warning for an `anthropic_skill`, the resource that publishes a folder of files as a skill, after someone has published a version of it by another route. The plan cannot show what changed in the skill's files. Terraform proposes to publish the files declared in the `file` blocks as a new version, and the next apply does so.

Agents that list the skill in `skills` without a `version` use the latest version, so they would then run on the declared files. If the outside edit is worth keeping, obtain it from whoever published it and copy it into the declared files before applying.